# Time limits on waiting in Claude's async tools

On the Claude Messages API, an async tool call is one that the application first answers with `status: "running"` and completes later. Claude calls the wait tool when it has nothing else to do or say until a result arrives. That call is a `tool_use` block named `wait`, in a response whose `stop_reason` is `tool_use`.

All waiting happens in the application. To hold a wait call is to leave it unanswered for some time; the response has already returned, so nothing remains open. An application holds when some call is running and `wait` is the only call in the response. It stops at whichever comes first: a running call has a result to send, the user writes, or time runs out.

Two optional numbers define that time. The developer sets `max_wait_seconds` (an integer from `1` to `86400`) on the tool, and Claude may set `timeout_seconds` in the input of one call. The API enforces neither.

| `max_wait_seconds` | `timeout_seconds` | Limit |
| --- | --- | --- |
| 600 | 120 | 120 seconds |
| 60 | 120 | 60 seconds |
| not set | not set | none |

The smaller value wins. With both absent, consider adding a limit of your own.

The limit governs a single wait, not the job. Claude can call `wait` again once the first one is answered, so an expired limit doesn't abandon stuck work. An application that wants to give up on a call that never finishes has to end that call early.

Long holds have a cost: a wait that lasts longer than the prompt cache's lifetime loses the cache.